**Pointing Claude Code at an organization's LLM gateway**

An organization that runs its own LLM gateway needs Claude Code to send requests to the gateway's address. The setting that does this is the `ANTHROPIC_BASE_URL` variable. An admin can distribute it through a managed settings file together with a credential, or developers can set it themselves. Routing is all it handles: replacing a claude.ai subscription login also takes a gateway credential or company sign-in.